**Q: All our traffic passes through an LLM gateway that tweaks parameters per model. It's a few releases behind. Can I point it at Claude Sonnet 5.6 anyway?**

Upgrade it first, to a release that recognizes the new ID (`claude-sonnet-5-6` on the Claude API). A gateway or framework that adapts requests according to the model ID depends on knowing that ID. A release that doesn't recognize it might send settings that Claude Sonnet 5.6 rejects.

Such settings include a thinking budget, turning thinking off, the sampling parameters `temperature`, `top_p` and `top_k`, and forced tool use. A request containing them can return a 400 error, even if the gateway added them and your own code did not.